Grace runs eight background Claude Code sessions during a game jam. The one handling level physics matters most, two have unhelpful names, and the finished ones clutter the list.

Agent view (`claude agents`, in research preview) has keys for tidying within a group:

- `Ctrl+T` pins a session to the top and keeps its process running while idle.
- `Shift+↑` or `Shift+↓` reorders sessions.
- `Ctrl+R` renames a session.
- `Enter` on a group header collapses that group.

Grace pins the physics session, renames the two vague ones, and collapses `Completed`. One exception applies to collapsing: while a filter is active, such as `s:working` typed into the dispatch input at the bottom of the screen, every group stays expanded.